**Matching one host, one port, or many subdomains in an MCP App**

A developer who shows their own website inside an MCP App view in Claude first decides how much the declaration should cover. One host on the default HTTPS port calls for an exact origin such as `https://editor.example.com`. The same host on port 8443 is written `https://editor.example.com:8443`. Hosts under `example.com`, however deeply nested, are covered by `https://*.example.com`, although a custom connector (one added by URL) declares its sites without wildcards. These three `https` forms are the only ones accepted in `_meta.ui.csp.frameDomains` on the view's `ui://` resource.